A finance director hears that the legal team will use Claude to plan the company's hiring in a new country, and she asks whether her team's analysis is being taken over. It is not. The `international-expansion` skill in the employment-legal plugin of Anthropic's claude-for-legal repository states that it does not replace Legal, Finance or HR. Each of those functions knows part of the picture, and the skill addresses the fact that nobody owns all of it.

The skill does four things. It maps the terrain of the expansion. It drafts the right questions for each stakeholder, so some of its output will be questions addressed to finance. It produces a briefing request that walks outside counsel through the country-specific issues. Finally, it creates a tracker that keeps the project moving across sessions.